**Script parsing Claude Code's `--print` JSON broke after an upgrade in mid-May 2025. Which release did that?**

The likely cause is Claude Code 0.2.117, released on May 17, 2025. It was marked as a breaking change: the JSON output of `--print` began returning nested message objects. The stated reason was forwards-compatibility as new metadata fields were introduced. A parser written against the earlier output had to be adjusted to read the nested objects.

Three additions shipped in 0.2.117 alongside that change: `settings.cleanupPeriodDays`, the `CLAUDE_CODE_API_KEY_HELPER_TTL_MS` environment variable, and `--debug` mode.